A team used to sending `inference_geo: "us"` on the first-party Claude API needs another approach after adopting Claude in Microsoft Foundry, where that parameter is not applicable. The goal of running inference only within the United States can still be met if the deployment is hosted on Azure. In that case the location follows from the type of deployment chosen, and the type that holds inference inside the US is named US Data Zone Standard.